While writing a small HTTP wrapper for her team, Fatima wants to list which Anthropic-specific headers her function should let callers pass when they create a credential store for agents. She doesn't want to guess names or types.

For Create a Vault (`POST /v1/vaults`) in the Claude API's Managed Agents beta, three headers are defined, and all three are optional. `anthropic-version` is a string. `anthropic-beta` is an array of `AnthropicBeta` values. `anthropic-workspace-id` is a string. A vault, the thing being created, stores credentials that agents use during sessions. As sample values for her wrapper, Fatima can look at the example requests, which set `anthropic-version: 2026-10-21` and `anthropic-beta: managed-agents-2026-04-01`; the Claude Platform on AWS example also sends `anthropic-workspace-id`.